A Claude Code version older than v2.1.281 skips a whole user, project, or local settings file if that file contains `"attribution": false`, because those versions reject the value. From v2.1.281 on, the same line is the short way to stop Claude Code from adding its commit trailer, pull request text, and session link. Check which versions read the file before you use the `false` form of `attribution`.